**Which site restrictions apply to a subagent's web tools?**

No single domain list overrides the others in a multiagent session of Claude Managed Agents (beta header `managed-agents-2026-04-01`). A thread has to satisfy every applicable list at once. The restrictions on `web_search` and `web_fetch` come from three places: the working agent's own `allowed_domains` and `blocked_domains`, those of any agent that called it, and whatever lists the session's agent has at present. This three-way rule covers each agent that appears in the `predefined_agents` list of `subagents`.